Adaptive thinking is always on in Claude Fable 5.2, so the control a developer has over thinking depth is the effort parameter. To find a suitable level after leaving Claude Fable 5.1, finish the migration by running your evals again and comparing results across effort levels. This comparison is called an effort sweep, and its starting point is the level that Claude Fable 5.2 applies by default: `high`.